`bedrock-mantle`, the Claude in Amazon Bedrock integration, is the shorter path to Claude Platform on AWS. Its request body format is already the Messages API, which leaves four changes: the base URL, the SigV4 service name, the model IDs, and a new `anthropic-workspace-id` header. `bedrock-runtime` users, who call InvokeModel or Converse, must in addition rewrite their request and response shapes to the Messages API format.